**Giving an agent persistent memory**

For a Claude Code agent to have memory that persists, its author chooses one of three scopes, `user`, `project` or `local`, and declares it in the agent's frontmatter. This option was added on February 6, 2026, in version 2.1.33. The field that takes the scope is `memory`, shown here with user scope:

```yaml
memory: user
```